**Claude Desktop SSH tasks longer than six hours**

An SSH session in Claude Desktop runs Claude Code on a remote machine, and with a Claude account a task there that needs more than six hours depends on Desktop renewing the remote sign-in. Keep Desktop running and connected, and keep your computer awake and online with the lid open. Use a login that asks for no password, passphrase, or code on the remote machine and on any jump host, so Desktop can reconnect after a network loss.